# Decision guide: is the Lloyd plugin an option for you?

Lloyd is The L Suite's plugin in the Claude marketplace. Three questions help establish whether it applies to a given person.

**1. Are you a member of The L Suite?**

Membership is the condition to check first. The L Suite marks Lloyd as "Members Only," and the plugin is presented as being for members of The L Suite. If you are not a member, Lloyd is not offered to you. If you are, continue to the next question.

**2. Are in-house counsel insights what you want?**

Lloyd provides in-house counsel insights. The L Suite's listing says that the plugin connects its users with the collective knowledge of The L Suite community, which it puts at 5,000+ in-house counsel, and it says that this knowledge is cited and sourced. Both the community figure and that description come from The L Suite itself.

**3. Which tools does it come with?**

Two tools are listed for Lloyd:

- `get_peer_insights`
- `find_vendors`

The listing gives these tools by name only, with no parameters or individual descriptions.

**Where to find it**

A member of The L Suite who wants these insights can find the plugin under the title "Lloyd by The L Suite" at claude.com/marketplace/plugins/lloyd. That page carries an "Add to Claude" link, which opens in a new tab.